The Claude API's Delete Organization Webhook Endpoint method, which is in beta, can be called from a shell with curl:

```bash
curl https://api.anthropic.com/v1/organizations/webhooks/$WEBHOOK_ENDPOINT_ID \
    -X DELETE \
    -H 'anthropic-version: 2026-10-21' \
    -H 'anthropic-beta: webhooks-2026-10-07' \
    -H "Authorization: Bearer $ANTHROPIC_API_KEY"
```

`$WEBHOOK_ENDPOINT_ID` holds the ID of the endpoint to delete, and `$ANTHROPIC_API_KEY` is passed as a bearer token. The command returns `404` if the beta header is dropped or if Anthropic has not turned organization webhook endpoints on for the organization. Organizations with HIPAA readiness enabled cannot use the feature.